A Claude Enterprise admin may want to confirm that spend limits are doing their job without holding back the organization's most engaged members. The useful signals are the members currently blocked, those close to their limit, the count of member-days lost in the current month, and time at limit, given both for everyone and for the top 10% by spend. The first three appear under "Blocked by a spend limit", and all of them are on the Usage page in Organization settings.